The `/kb-article` skill in Anthropic's customer-support plugin (knowledge-work-plugins repository) lists four best practices for how-to knowledge base articles. Each step should start with a verb. Navigation should be given as a specific path, such as "Go to Settings > Integrations > API Keys". The article should mention what the user should see after each step, for example "You should see a green confirmation banner". And the steps should be tested firsthand or verified against a recent ticket resolution.